**Q: I mount a git worktree into a container and run `claude -p` there. The allow rules in `.claude/settings.local.json` seem to be ignored. Is the file not being found?**

The likelier explanation is folder trust. Claude Code 2.1.325 (November 13, 2026) changed `-p` runs and SDK runs in a worktree or submodule that is mounted into a container: the allow rules from `.claude/settings.local.json` were applied only once the folder is trusted. Until then, those rules don't take effect even though the file is present. The same condition holds if you swap the worktree for a submodule, or drive the run from the SDK rather than with `claude -p`.